Building a request URL for the Xweather Weather API and then running it is one job that a Claude marketplace plugin is listed for. Generating static map images and tile URLs is another, and setting up push data delivery is a third. The plugin whose listing names all three jobs is Xweather API & Maps.